A chess-coaching site has an agent annotate uploaded game files and post a note to Slack. Its developer left the sandbox's network setting blank, reasoning that whatever happens by default is probably fine.

In Claude Managed Agents, the environment config defines the sandbox, and its `networking` value should always be set explicitly instead of left to the API default. The choices are `limited` and `unrestricted`. `limited` is the preferred one, opened only as far as the job requires. For the chess agent, that means letting the Slack MCP server through with `allow_mcp_servers: true` or by adding its domain to `allowed_hosts`, and adding `allow_package_managers: true` only if the job installs packages.

`unrestricted` is reserved for agents that must reach hosts nobody can list in advance. Every host that this agent needs is known, so it does not qualify.